One large repository holds all of a university lab's code, and each research group owns a subfolder. Yuki, who manages the imaging group's folder, wanted her group's Claude Code skills to live beside her group's files, not at the top level among everyone else's.

Claude Code 2.1.6 added automatic discovery of skills from nested `.claude/skills` directories when working with files in subdirectories. Yuki could create a directory of that name inside her group's subfolder and put the skills there:

```
imaging/.claude/skills
```

Discovery is automatic, and it is tied to a condition: it happens when working with files in subdirectories. For Yuki, the nested skills are discovered when the work in Claude Code involves files in her group's subdirectory.